# How to explain a reopened month to a finance team

A team lead notices that October's project figures differ from the copy saved a few weeks earlier. These steps find the reason in a Usage and Cost Analytics API report by project and project tag. This reporting is in beta and uses the header `analytics-usage-cost-2026-08-24`.

**Step 1: Set the expectation.** No fixed date closes a month in this API, so changes to past rows are normal. Two signs can look like proof of completeness and aren't. The rows can add up to the total, and the response's `data_refreshed_at` timestamp (java, php: `dataRefreshedAt`; csharp, go: `DataRefreshedAt`) can fall after the last day of the month, while the month is still incomplete.

**Step 2: Compare the organization's total in both copies.** A different total means that usage and cost themselves were updated later, which the API's data freshness rules allow.

**Step 3: Look for movement between projects.** Some usage from before December 15, 2026 (UTC) can change projects. A move of this kind shifts amounts among project rows and has no effect on the organization's total, so it can't account for a total that grew or shrank.

**Step 4: Collect all rows for the project before quoting its spend.** A project tag is a key and value attached to a project, such as a cost code. If someone set, changed, or removed the project's value during the report's range, the same project ID appears beside different values. Every value that has usage or cost receives a row of its own, and quoting only one of those rows understates what the project spent in that month.